**`anthropic-efs-ingest` and other fixed role names**

`anthropic-efs-ingest` is an example of a fixed role name. On Claude Platform, a customer-owned bucket for Enterprise Frontier Safeguards (EFS, in beta) whose roles carry fixed names can't receive Transcripts and Safety Cases. Buckets whose role names start with `anthropic-efs-<RoleDigest>-` can receive them. The way forward from fixed names is to change to a new bucket and select it under both storage settings, **Safety Case and Transcript storage** and **Sealed Safety Data storage**.